Five token fields make up each row of `GET /v1/organizations/analytics/usage` in Claude Platform's Usage and Cost Analytics API:

```
uncached_input_tokens
cache_read_input_tokens
cache_creation.ephemeral_5m_input_tokens
cache_creation.ephemeral_1h_input_tokens
output_tokens
```

The first is input that the prompt cache did not serve, the second is input read from the cache, the two `cache_creation` fields count cache writes, and the last counts output. Cost levers such as prompt caching and output-token hygiene act on exactly these quantities.